**Why is Claude asking me for tags when I create a project?**

*I'm on our Enterprise plan, and the new project form wants values for some tags. What are these for, and can only I see what I enter?*

Those are project tags, which are used to track spend by cost code. If you're on a Claude Enterprise plan and your organization requires them, you have to set a value for each required tag as part of creating the project. What you enter isn't visible to you alone: tag names and tag values can be seen by all users in your organization, so keep sensitive information out of them.